**I keep seeing "customer-owned storage" in the Enterprise Frontier Safeguards material. What ends up there, and whose account is it in?**

Customer-owned storage is a bucket in your organization's own cloud account. Enterprise Frontier Safeguards (EFS), the beta Zero Data Retention offering for eligible organizations using Claude's most capable models, writes your Sealed Safety Data to it. That data consists of prompts, responses, and model reasoning, encrypted in Anthropic's format.

Owning the bucket doesn't let your team read the Sealed Safety Data inside it. Your cloud provider bills you for the storage as usual, including reads, writes, and data egress, while Anthropic charges nothing for EFS.

On Amazon Bedrock and on Claude Models on Google Cloud (Google managed), EFS might not write Claude Opus 5.6 data to your bucket.